**I'm writing a parser for the skill versions response. Is the body a bare JSON array, or is it wrapped in something?**

It is wrapped in an object. List Skill Versions, the beta Claude API endpoint `GET /v1/skills/{skill_id}/versions`, returns two top-level fields. The first, `data`, is an array of `BetaSkillVersion` objects and holds the versions on the current page. The second, `next_page`, is either a string token for fetching the next page or `null` when there are no more results. Your type for `next_page` must therefore be nullable. Read the versions from `data`, and when `next_page` holds a string, send it as the `page` query parameter of the next request.